Rafael's MCP server books meeting rooms, and one operation cannot finish without a feature that the client has to provide. Some clients send an empty capabilities object, `"io.modelcontextprotocol/clientCapabilities": {}`, and his server goes ahead anyway, hoping the feature is there.

The Model Context Protocol (MCP) specification 2026-07-28 forbids that guess. Each request declares the client's relevant capabilities in the `_meta` field `io.modelcontextprotocol/clientCapabilities`, and a server must not rely on capabilities the client has not declared.

When processing a request needs a capability missing from that field, the server must return `MissingRequiredClientCapabilityError`, error code `-32021`, with `data.requiredCapabilities` listing the missing capabilities. Over HTTP, the response status must be `400 Bad Request`. Rafael changes his handler to check the declared capabilities on each request and to return this error whenever the one it needs is absent.